**A VM and a pod sharing one Entra issuer**

When a virtual machine with a managed identity and an Azure Kubernetes Service (AKS) pod on Entra Workload Identity both reach the Claude API from one Microsoft Entra tenant, the federation issuer has to accept the longer token lifetime of the two. Accepting longer-lived tokens also extends the time in which a leaked one can be exchanged. Keep each federation rule's `oid` match tight so that fewer identities can exchange tokens, and disable the rule if a token leaks. The issuer value that serves both workloads is `86400`, set in `max_jwt_lifetime_seconds`.